Part of one civil servant's job is asking online companies, on behalf of his government department, to take material down. A new file concerns Anthropic, the company that makes Claude, and his first thought is to report it the way any member of the public would. A governmental submission to remove content has its own route: Anthropic's designated email contact for authorities and regulators. He finds the address in the Claude Help Center article "Point of Contact for Authorities and Regulators" and emails the submission to it. The deciding factor is who is asking. Removal submissions from a government use this reserved address, while removal requests from users go through Anthropic's Illegal Content Reporting mechanisms instead.